# Troubleshooting: `print()` shows nothing on a local MCP server

**Applies to:** a local MCP server written with the MCP Python SDK (version 2) and used from an app such as Claude Code.

**Symptom.** You added `print()` inside a tool to watch what it does, but the text usually doesn't appear.

**Check how the server starts.** A minimal `server.py` creates the server, defines tools with the `mcp` variable, and ends by running it:

```python
from mcp.server import MCPServer

mcp = MCPServer("rooms")

# your tools go here

if __name__ == "__main__":
    mcp.run()
```

That `mcp.run()` call uses stdio, meaning standard input and output.

**Cause.** Under stdio, Claude Code starts your server as a program on the same computer. Messages from Claude Code arrive on the server's standard input, and the server replies on its standard output. Python's `print()` writes to that same standard output. The stream is connected to Claude Code rather than to your terminal, which explains the missing text. It is also reserved: on a stdio server, only MCP messages can go to standard output.

**Fix.** Replace `print()` with Python's `logging` module. It sends each line immediately to standard error, a separate output that apps can show you as the server's log.

```python
import logging

logger = logging.getLogger(__name__)

# Inside a tool:
logger.info("Searching rooms")  # goes to standard error right away
```

Remove the remaining `print()` calls from your tools, then look for the messages in the server log that your app displays.